**How long should my script poll after switching a Claude Enterprise plugin to another version? And will the switch add an entry to the version history?**

No polling is needed after a success. With the Plugins API, `POST /v1/organizations/plugins/{plugin_id}` delivers the change to members before the response returns. The version list stays as it was too, because the request uploads no files and creates no version. It only selects an existing version of an organization-owned plugin.

The response is the whole plugin object, so you can confirm the result from it. It includes `served_version_id`, `latest_version_id`, `manifest_version`, `content_scan` and `components`. It also shows `served_version_pinned: true`, because every successful change pins the plugin to that version, and a pinned plugin cannot be unpinned. The call requires the `write:plugins` scope.